Users of a payroll scheduling app sometimes tap "Approve" twice when an agent asks to publish a shift plan. Since the backend moved to self-hosted Claude Managed Agents 0.20.0, the second tap leaves a spinner on screen indefinitely.

The client's logic is to send an answer to a tool call and then block until a `session.status_idle` event arrives. In 0.20.0, a repeated answer might get no idle event. The first tap already closed the call, so the second has nothing guaranteed to wait for.

This applies to all three kinds of answer: approving a call, denying it, and sending a result for it. The app should keep track of which tool calls are already closed and skip the wait for `session.status_idle` whenever it answers one of them again, including on automatic retries.